**Q: How do I cap the number of agents a task spins up in Abo Fles?**

Use the `/agents` command, which the Abo Fles plugin's Claude marketplace listing calls the agent gate. It shows or sets how many agents a task may start.

```
/agents
```

The listing gives four settings. With auto, the number is sized by tier. With N, a number, the limit applies to this task. The other two settings are off and ask again. For a cap on one particular task, N is the setting that fits, while auto leaves the sizing to the plugin. The same command serves for checking the current setting as well as for changing it.